A marketing agency retires a campaign and its developer removes the campaign's claude.ai project by script. A week later, a page that Claude had published during the campaign is still around, and draft files still sit on a designer's laptop and on the agency's own runner machine.

This is how the Compliance API behaves for Claude Enterprise organizations. Delete project, called on a project in the new projects experience, covers the project, its remote sessions, its attachments, and the memory that Claude keeps for it. Artifacts that the project's sessions published remain after the call. Files that the sessions left on users' computers or on self-hosted runners remain too.

Repeating the delete won't reach them. The agency's retirement checklist needs separate items for published artifacts, for team members' computers, and for each self-hosted runner, in addition to the Delete project call.